Five minutes and a single use are the limits on the shortest-lived of the three Zoom OAuth token types, according to the Zoom plugin's oauth skill in Anthropic's knowledge-work-plugins repository. It appears only in User OAuth and Device Flow, where an app trades it for an access token. After that trade it is no longer valid. This temporary item is the authorization code.